While tuning costs on a language-learning conversation partner, an engineer experiments freely: a caching hint on the system prompt in one build, on an old lesson message in the next, and none at all in a third. Learners resume their chats across these builds, and a teammate files the changing hints as a likely cause of lost reasoning.

The ticket can be closed. Claude API conversations that send earlier `thinking` blocks back rely on preserved thinking, whose prefix check confirms that everything before a block matches what was there when the block was produced. `cache_control` markers play no part in that comparison. They can be added, moved or removed anywhere in the request, and the earlier thinking blocks keep verifying. When auditing request diffs for edits, mark differences that consist only of `cache_control` as checked and fine, and look for real content changes elsewhere.